`strict_mcp_config` limits which MCP (Model Context Protocol) servers the CLI uses. The Claude Agent SDK for Python added it to `ClaudeAgentOptions` in version 0.1.74. When it is `True`, only the servers passed through `mcp_servers` are used, and project, user and global MCP configurations are ignored. The result is a fully deterministic set of servers.

```python
# servers: the application's own MCP server configuration
options = ClaudeAgentOptions(mcp_servers=servers, strict_mcp_config=True)
```